**Android minimum version for keeping chat search terms out of URLs: same number as iOS?**

No, Android has its own number: 1.261123. Claude for Android earlier than 1.261123 places chat search terms in the request URL, where they might be recorded in logs outside a Claude Enterprise organization's customer-managed encryption key (CMEK). Update to 1.261123 or later and chat search terms stay out of the URL. The corresponding cutoff for Claude for iOS is 1.260916, so don't apply it to Android phones. Searches that look up projects, artifacts, or members by name are a separate case and send typed terms in the URL on the web and in the apps.